**Can I build one MCP deployment server with an environment argument, then allow Claude Code to call it only for staging?**

An allowlist can't make that distinction. A rule that allows an MCP tool in Claude Code names the server and the tool, and it does not cover the tool's arguments. With a single server, the rule could not tell a staging release from a production one.

Run a separate MCP server per environment instead, for example `deploy-dev`, `deploy-staging` and `deploy-prod`. A rule such as `mcp__deploy-staging__release` then applies to staging alone. Deploy, status and rollback become tools scoped per environment, so the agent's deployment powers are an allowlist and not a shell script holding credentials.